A developer is building a security training platform on Claude Fable 5, where learners ask about attacks and defenses. He wants to plan for requests that come back refused. Before sketching his own mechanism for noticing a refusal and handing the question to a different model, he looks for a guide written for the model he uses.

Anthropic's cookbook has one, titled "Classifier fallback and billing for Claude Fable 5", at https://platform.claude.com/cookbook/fable-5-fallback-billing-guide. It covers detecting a refused request and falling back to another model. Fallback here means sending the work to a different model after a refusal. The guide addresses two places where that can happen: on the server or in the SDK. That covers both halves of his problem, spotting the refusal and switching models, so he can read it before choosing between server-side and SDK fallback for the training platform.